Hiro builds a story-drafting tool for a publisher of mystery novels. He wants to try two Claude models that his installed C# package predates, and when a request is declined, he would like a backup attempt to happen on the server instead of in his own code. His project has Anthropic.Aws pinned at 0.4.0.

The release he needs is 0.5.0 of Anthropic.Aws, the AWS package of the Anthropic C# SDK. Published on 2026-06-09, it added support for the models `claude-mythos-5` and `claude-fable-5`, together with support for server-side fallbacks on refusal, that is, fallbacks handled on the server side when a request is refused. Hiro raises his pinned version from 0.4.0 to 0.5.0. For API providers that do not support server-side fallbacks, the same release also added client-side fallbacks middleware.